**Console or claude.ai? I can never remember which site holds the settings for bringing our own Google Cloud KMS key.**

That depends on the product you are setting up customer-managed encryption keys (CMEK) for. The section is named **Encryption keys** in both, but it sits on different pages.

* **Claude Platform:** open the Data retention page in the Claude Console. When **Encryption keys** doesn't show, choose **Organization** in the dropdown menu at the top of the page.
* **Claude Enterprise:** in claude.ai, go to **Organization settings**, open the Data and privacy page, and look for **Encryption keys**.

You need to be an Organization Admin on Claude Platform, or an Owner or Primary Owner on Claude Enterprise.